**Idle compaction in Claude Desktop is only for sessions running locally, right? Mine go over SSH.**

No, SSH sessions are covered too. According to the Claude changelog, idle compaction, which summarizes a conversation of 200K tokens or more after about an hour of inactivity, also runs in two places: the VS Code extension and Claude Desktop's Code tab. Within the Code tab, it applies to sessions on your own machine and to sessions over SSH. A long SSH session that you leave idle in the Code tab for about an hour is therefore summarized, and if the prompt cache has expired, your next message sends that summary instead of the full conversation.